An `ant apply` agent file defines a Claude Managed Agents agent (beta), and its YAML frontmatter is where the `multiagent` block belongs. That block is the same one passed to `client.beta.agents.create()` in the Python or TypeScript SDK. To enable dynamic workflows, in which the agent writes a workflow that runs other agents, use the `multiagent_20261001` type with `workflows` enabled:

```yaml
---
multiagent:
  type: multiagent_20261001
  workflows:
    type: enabled
---
```